**An agent loop that keeps paying for the same request**

A Claude API agent loop can end up resending one request over and over, with a charge for every attempt. This happens when the code handles only the `end_turn` and `tool_use` stop reasons. Once a response is truncated at `max_tokens`, neither branch runs, the `messages` list stays unchanged, and `while True` fires the same call again. The fix is a third branch that exits on every other stop reason, `refusal` included. In Python it is the `else` placed after the two `response.stop_reason` checks:

```python
    else:
        # Any other stop reason, such as max_tokens or refusal.
        print(f"Stopped early: {response.stop_reason}")
        break
```